Testers of a browser-extension auditing service complain that it knows nothing about a framework release from August 2026, even though the model it uses came out that September. The developer suspects a bad prompt.

The dates explain it. Claude Mythos 5.1, available only to verified organizations, was released on September 1, 2026, but its training data cutoff is June 2026. Its reliable knowledge cutoff, the date through which the model's knowledge is most extensive and reliable, is June 2026 as well.

An August release falls after both dates. For anything newer than June 2026, the service should supply the material itself, for example by placing the framework's release notes in the request, where the 1M-token context window of Claude Mythos 5.1 gives ample room.